**Reading a colleague's Managed Agents code, I see both `default_config` and `configs` on the toolset entry. Aren't those redundant?**

They work at different levels. In a Claude Managed Agents agent, `default_config` on the `agent_toolset_20260401` entry is the default configuration for the toolset, while `configs` adjusts individual tools by name. This TypeScript entry in the agent's `tools` array enables the toolset under the `auto` permission policy and switches both web tools off:

```typescript
{
  type: "agent_toolset_20260401",
  default_config: { enabled: true, permission_policy: { type: "auto" } },
  configs: [
    { name: "web_fetch", enabled: false },
    { name: "web_search", enabled: false },
  ],
}
```

Set `enabled` to true on `web_fetch` or `web_search` only when the job needs the web. Under `auto`, a tool call can pause for your approval. Answer `deny` when nobody is watching the run, and never answer `allow` to every paused call.